**If I add the Insider One plugin from the Claude marketplace, Claude can edit our campaigns and records directly, right?**

No. According to the Insider One listing in the Claude marketplace, Insider MCP, the component behind the plugin, provides controlled, read-only access to Insider CDP and APIs. It lets AI-powered clients query that data securely in natural language, so the access covers reading and querying, not making changes. The listing also says that Insider MCP fully respects the authentication, permission and governance models that already exist.